**Reading the Python that Claude generated to call my tool, I see a bare `await` outside any function, wrapped in `json.loads`. Is that a bug?**

It's the expected pattern. With programmatic tool calling on the Claude API, your tools are exposed inside the code execution container as async functions, and Claude's code awaits them using top-level `await`. A typical line is:

```python
rows = json.loads(await query_database({"sql": "<sql>"}))
```

The `json.loads` is there because each tool function returns a string, the text of the `tool_result` you sent. When the script needs that result as structured data, such as rows from a SQL query, it parses the string first.